**Errors, test cards and modern APIs in a Stripe integration**

Working out how to use modern Stripe APIs like CheckoutSessions, PaymentIntents or the Billing APIs, finding a test card that matches a given scenario, and understanding an error through code samples in one's programming language are three needs in payment development. Each corresponds to a key feature that the claude.com marketplace lists for one plugin, the Stripe plugin for Claude.